**Test plan: credential selection in the Anthropic PHP SDK v1**

These cases pin down how `Anthropic\Client` chooses among `apiKey`, `authToken`, `credentials` and the environment in v1, the PHP release for Claude API version `2026-10-21`. A profile is a named credential source stored on disk.

| Setup | Call | Expected result |
| --- | --- | --- |
| Any environment | `new Client(apiKey: $key, authToken: $token)` | `\InvalidArgumentException`; earlier versions sent both, each in its own header |
| `ANTHROPIC_API_KEY` set | `new Client(authToken: $token)` | Only the token is sent; earlier versions added the environment's key |
| `ANTHROPIC_API_KEY` set | `new Client(apiKey: '')` | No credential is sent, because an empty string counts as passed |
| `ANTHROPIC_API_KEY` set | `new Client(apiKey: null)` | The environment's key is used, because `null` counts as not passed |
| Only `ANTHROPIC_PROFILE` set, naming a missing or invalid profile | `new Client()` | `Anthropic\Core\Exceptions\AnthropicException`; earlier versions skipped it |
| No variables, no `active_config` file | `new Client()` | The `default` profile is used; earlier versions used no profile |

One more group of tests should cover precedence. With no credential argument, the client stops at the first match among `ANTHROPIC_API_KEY`, `ANTHROPIC_AUTH_TOKEN`, the profile in `ANTHROPIC_PROFILE`, the workload identity federation variables, and the active profile on disk. The last two have swapped places in PHP, so include a case where both exist and the federation variables win. The active profile is whichever one `active_config` names.

A team that ports this plan to the Ruby SDK keeps the same order, which did not change there. It expects `ArgumentError` when two or more of `api_key:`, `auth_token:`, `credentials:` and `config:` are passed to `Anthropic::Client.new`, and uses `nil` for "not passed". Ruby's platform clients follow their own rules and need separate tests.